**Q: I flipped `chatAdvancedFileAnalysisEnabled` in our Claude Desktop config and nothing changed. Did I misspell it?**

The spelling is right, but the setting is gone. Claude Desktop v19.56994.1, released December 22, 2026, removed `chatAdvancedFileAnalysisEnabled` from the settings for third-party (3P) deployments, and the removal was marked as a breaking change. The setting `desktopHome` replaced it.

The old key had stopped working shortly before its removal. Versions from 4.16336.0 on have ignored `chatAdvancedFileAnalysisEnabled` since December 17, 2026, so changing it has no effect on those versions. Use `desktopHome` instead.